A community theater volunteer maintains a Python script that downloads a play review, strips the HTML by hand and pastes the text into a prompt. The web fetch tool in the Claude Messages API replaces those steps. It is a server tool: the API retrieves the page during the request, so the script runs no download and returns no `tool_result` for it.

With the Python SDK, the URL goes in the user message and the basic tool version goes in `tools`:

```python
client = anthropic.Anthropic()

response = client.messages.create(
    model="claude-opus-5-6",
    max_tokens=4096,
    messages=[
        {
            "role": "user",
            "content": "Please analyze the content at https://example.com/article",
        }
    ],
    tools=[{"type": "web_fetch_20250910", "name": "web_fetch", "max_uses": 5}],
)
print(response)
```

Here `max_uses` caps the turn at five fetches. Sites rendered dynamically with JavaScript are currently not supported.